`is_coordinated` is a field on Compliance API project results. From November 30, 2026, it was `true` for projects of the new projects experience (in beta for Claude Enterprise organizations), and those projects carried IDs starting with `chan_`. Their sessions were returned by the remote session endpoints. The remote session list also gained a `project_ids[]` filter, which takes only the IDs of these new projects.